**21 days to accept**

Twenty-one days is the window to keep in mind when automating onboarding for a Claude Console or Claude Enterprise organization. If a script invites a new hire 30 days before they start and they wait until their first day to respond, the invitation will already have lapsed. The duration can't be adjusted, so time the request to fit. This limit is the expiration period of organization invites handled through the Admin API.